A privileged header does not protect an NDA triage result once it is pasted somewhere outside the privilege circle, such as a company-wide list or a public channel. Rather than adding the header without comment and assisting with the paste, Claude is directed to raise the issue and let the user pick a legal-only privileged version, a sanitized version for the wider audience, or both. This guidance is part of the `nda-review` skill in the commercial-legal plugin from Anthropic's claude-for-legal repository.